A 401 error on an Admin API request for customer-owned storage in Enterprise Frontier Safeguards (EFS, beta) is handled by getting a new token, since the credential is short-lived. That credential is an access token with the `org:admin` scope, belonging to an account that has the admin role. Each request that registers, checks, or attaches the Amazon S3 bucket needs it.